A command in the `code-quality` example plugin declares what it is called and what it does in two YAML frontmatter keys, `name` and `description`, placed between `---` lines at the top of the file. The instructions come afterward as Markdown.

```markdown
---
name: test
description: Run test suite with coverage reporting
---

# Test Command
```

The plugin-structure skill of plugin-dev (anthropics/claude-plugins-official) shows this pattern in two files of its standard Claude Code plugin example, `commands/test.md` above and `commands/lint.md`.